Leila buys ads for a furniture retailer on Instagram, Google and Bing. Each network organizes its numbers differently, and she wants to ask Claude about all three at the right level of detail.

Three skills in the Windsor.ai for Shopping Feeds plugin cover her networks, and each one both analyzes and manages its platform through Windsor.ai. The `facebook-ads` skill handles Meta Ads, meaning Facebook and Instagram ad placements, with campaign, ad set or ad metrics. The `google-ads` skill handles Google Ads, pulling campaign, ad group or keyword metrics such as cost, impressions and clicks. The `microsoft-ads` skill handles Microsoft Advertising (Bing Ads), with campaign, ad group, keyword or ad metrics such as spend.

A question about an Instagram ad set therefore belongs to `facebook-ads`, while keyword questions go to `google-ads` or `microsoft-ads`.